# Test plan: checking a Claude API feature for hallucinations

This plan covers a feature in which Claude summarizes quarterly sales reports. It looks for hallucinations, which are statements that are factually incorrect or inconsistent with the report Claude received. Three advanced verification techniques make up the checks.

**Check A: repeat the prompt.** Send one report with one unchanged prompt several times, then lay the summaries side by side. This is best-of-N verification. Record every point on which the outputs disagree, such as a growth figure that changes between runs. A disagreement could indicate a hallucination, so look the figure up in the report.

**Check B: read the reasoning.** When a summary looks wrong, apply chain-of-thought verification. Use Claude's thinking feature with `display: "summarized"` and review the summarized reasoning found in the `thinking` blocks. Faulty logic or a faulty assumption can show up there.

**Check C: send the output back.** Iterative refinement treats an output from Claude as input to a follow-up prompt that asks Claude to verify or expand on what it said earlier. Inconsistencies can be caught and corrected this way.

```text
<report>
{{REPORT}}
</report>

<previous_summary>
{{SUMMARY}}
</previous_summary>

Verify each statement in the previous summary against the report,
and correct any inconsistencies you find.
```

**Interpreting a pass.** A summary that clears all three checks may still contain an error. These techniques, like the others used against hallucination, bring a significant reduction and stop short of eliminating it. Critical information always needs validation, especially when a high-stakes decision depends on it, so figures bound for a budget decision are checked against the report by a person.